**Parallel tool use: one result for every call**

Parallel tool use means that a single Claude Messages API response requests several tools at once. It is on by default, so `content` can hold multiple `tool_use` blocks, each describing one call. The next `user` message must answer all of them, with a separate `tool_result` block per call. This Python snippet for the Anthropic SDK builds that list, where `run_tool` stands for your own function:

```python
tool_results = [
    {
        "type": "tool_result",
        "tool_use_id": block.id,
        "content": run_tool(block.name, block.input),
    }
    for block in response.content
    if block.type == "tool_use"
]
```